**Our AWS account restricts KMS access by IP address. Will that get in the way of Claude CMEK, and what should I ask our AWS admin for?**

It will unless the restriction allows Anthropic's outbound IP addresses. Any IP restriction on AWS KMS access has to permit them when you use customer-managed encryption keys (CMEK) with Claude Platform or Claude Enterprise.

Ask your admin for two more things, both for the person who creates the key:

- `kms:CreateKey`, to create the AWS KMS key
- `kms:PutKeyPolicy`, to set its key policy

The second one matters because the key policy is how Anthropic's IAM role gets access to the key. Have the permissions and the IP allowance in place before you start.